Six agent jobs are busy processing last night's telescope images for an amateur observatory network. The developer has two chores waiting, editing one container setup and retiring another, and she wonders whether both must wait until the jobs end.

Neither has to wait in Claude Managed Agents. Each setup is an environment, a configuration template for spinning up containers, and existing sessions are unaffected by both operations.

```
POST /v1/environments/{id}
POST /v1/environments/{id}/archive
```

The first request is an update. Its changes apply only to new containers, so the running sessions keep the config they started with, which also means an edit cannot fix a job in flight. The second request archives the environment, and sessions already on it continue running. Archiving does make the environment read-only, blocks new sessions from referencing it, and cannot be undone.